Claude Sonnet 4, Opus 4 and Opus 4.1 began counting as retired models on Microsoft Foundry in Claude Code 2.1.332 (November 25, 2026). The change had two effects for Foundry users. Step-downs, in which Claude Code moves to an older model, stopped above these three models. A pin to any one of them produced a warning that the model was retired.